A company that wants Claude inside its own product, as opposed to using Claude as an assistant for its staff's coding or writing, needs a route from an initial API call to a production deployment. Developers travel that route with the API, Claude Console, and MCP. The Anthropic product that brings these together for building Claude into products is Claude Platform.